**Q: Does effort level affect my usage limit?**

Yes. In Claude Chat and Cowork on claude.ai, the limit is counted in tokens, the small units of text Claude processes, and the effort setting influences how many of them a task consumes.

At lower effort, Claude uses fewer tokens, so less of your limit goes to each task. At higher effort the opposite holds. The additional thinking, tool use, checking and revision use more tokens, spend more of the limit and make you wait longer for the answer. Matching the level to the task matters for that reason: high effort on a task that doesn't call for it costs you both time and usage.